**`:"session.status_idle"` and `requires_action` (Claude Managed Agents, Ruby SDK)**

`:"session.status_idle"` is normally the cue for a Ruby event loop over a Managed Agents (beta) session to break. One case is exempt: when `event.stop_reason.type` equals `:requires_action`, the session is waiting on you, so streaming continues. The paused calls are not answered in the idle branch. Each one is handled at its own tool-call event.

```ruby
# inside stream.each do |event|
case event.type
in :"session.status_idle"
  break unless event.stop_reason.type == :requires_action
else
  # other branches, including tool-call handling
end
```